When a call to archive a federation issuer (a registered external OIDC identity provider) on the Claude API comes back with HTTP 403, read `error.details.error_code` in the response body. Beyond the general HTTP errors that apply to every method, the beta Archive Federation Issuer endpoint (`POST /v1/organizations/federation_issuers/{federation_issuer_id}/archive`) has one error code of its own with that status, and its value is `sandbox_egress_restricted`.